**Can Claude Desktop clear out old chats automatically? And would that wipe people's projects too?**

It can delete idle chats, and projects and memory stay. Set the managed-configuration key `chatSessionRetentionDays`, labeled "Chat retention period", to an integer from 1 to 3,650. Claude Desktop then deletes chats, together with their files, after that many days without activity. A value of `90`, for instance, targets chats with no activity for 90 days.

The key has been available since version 1.52386.0 and applies only in third-party mode. When it is unset there is no deletion, and an unreadable value deletes nothing. Before choosing a number, know that deletion can start soon after the app gets the period and that pinned sessions are deleted too.